**Can I edit the system prompt mid-conversation?**

*The Claude Messages API is stateless by default, so I figured I could rewrite my system prompt, swap tools, or tidy up old messages between turns. Any harm?*

There can be. Once you've sent a Messages API request, leave its `system` (the system prompt), its `tools` and its messages as they were for the remainder of that conversation.

The risk involves `thinking` blocks, which can appear in a response's `content` array and which you send back in later requests. If you have changed `system`, `tools` or earlier messages, returning those blocks to a model with preserved thinking can produce a 400 error.

Extend the conversation by appending instead. Add the response's `content` unchanged as an `assistant` message, add the next `user` message, and leave what you already sent alone.